**`web_search.user_location`**

`user_location` gives the approximate user location for search result localization in the Anthropic Terraform provider's `anthropic_beta_agents` data source. The block has four read-only String attributes. `city` is the city name, and `region` is the region or state name. `country` is a two-letter ISO 3166-1 country code in uppercase. `timezone` is an IANA timezone identifier, for example "America/Los_Angeles".

```
items.tools.agent_toolset_20260401.configs.web_search.user_location
  city      (String)
  country   (String)
  region    (String)
  timezone  (String)
```